`ahrefs-internal-links` is among the twelve read-only Agent Skills in the Ahrefs Skills - Automations.app plugin, which appears in the Claude marketplace on claude.com. It reviews the Link Opportunities found in Ahrefs Site Audit. The review uses two kinds of check: relevance checks and canonical destination checks.